**Q: I've got about ten things I consider non-negotiable for my opening. My understanding is that the hiring-screener skill wants that list much shorter. True?**

A: Yes. The rubric reference for the hiring-screener skill in Anthropic's Small Business plugin says to keep the must-have list, meaning the items whose absence disqualifies a candidate, short and honest at three or four items. Its examples are the license the work legally requires, a clean driving record for a driving role, and availability for the actual shift. The stated reason is that a must-have that is really a nice-to-have shrinks the field for no reason and disproportionately screens out good candidates from non-traditional paths.